Error stack traces and performance timings can keep leaving a device running Claude Desktop even when the app's crash reporting has not started. That combination occurs when the Enterprise Admin Console has limited the configuration kept on disk to the organization ID and restrictions. The traces and timings continue in that state unless a separate key, `disableEssentialTelemetry`, is on. The disk-limiting setting that keeps crash reporting from starting is `disableLocalConfigCache`.